`BetaManagedAgentsAgentParams::with()` is the typed way for a Claude Managed Agents session to reference its agent in the Anthropic PHP SDK. It takes `id` and `version`, so it names an agent version along with the agent. The simpler alternative passes only the ID, as `agent: $agent->id`. Omitting `type:` as shown here assumes PHP SDK 1.0.0 or later.

```php
$session = $client->beta->sessions->create(
    agent: BetaManagedAgentsAgentParams::with(id: $agent->id, version: $agent->version),
    environmentID: $environment->id,
);
```